**Q: How do you tell if a self-improving agent system is getting better overall?**

The Warp team recommends tracking the global metrics that humans already watch: time to merge, contributor count and cost. Those metrics should also be fed back into the improver agents, the scheduled observers in Warp's framework that read human feedback and propose edits to each agent's base skill file. On deployment, Warp's advice is to go crawl-walk-run, meaning in stages. The guidance comes from Warp's best practices for self-improving agents built with skills on the Claude Platform, a pattern the company uses across its open-source repo.